**Q: After my import, Claude remembers my projects and the programming languages I use, but my hobbies didn't make it. Is that a bug?**

That can be expected behavior. Claude's memory is designed to focus on work-related topics, which makes Claude a more effective collaborator. As a result, when you import memories from another AI provider, Claude may not retain personal details unrelated to work. Imports are also experimental, so some memories may fail to be incorporated. To add a missing detail in the new memory experience, ask Claude in chat, or use the "Tell Claude what to change" box, reached through Settings > Your Claude and "Open" next to Claude's memory (Settings > Memory in the older layout).